Sam maintains a conversation viewer that links exported Claude Code replies to lines in saved session transcripts. He expected one transcript line per reply, found several, and cannot tell which one a log record points to.

Claude Code persists an API response as one transcript entry per content block. The `message.uuid` attribute on the `claude_code.assistant_response` OpenTelemetry event identifies one of those entries, and which one depends on the kind of event. For a text reply (no `tool_use_id`), it is the last entry, the one that the next turn's `parentUuid` chains from. For an event with `tool_use_id`, a message Claude sent through a tool call (v2.1.332 or later), it is the entry that holds the tool call.

Since the transcript format is internal to Claude Code and changes between versions, Sam should treat this join as version-specific.